Removing one phone number from a Zoom Phone auto receptionist and removing all of them require the same granular OAuth scope: both "Unassign a phone number" and "Unassign all phone numbers" list `phone:delete:auto_receptionist_number:admin` or `phone:delete:auto_receptionist_number:master`. Going the other way, "Assign phone numbers" lists `phone:write:auto_receptionist_number:admin` or `phone:write:auto_receptionist_number:master`. In `granular-scopes.md`, the endpoint-to-scope reference of the partner-built Zoom plugin for Claude, the resource behind all three of these endpoints is `auto_receptionist_number`.